`archil/` is a self-hosted sandbox demo for Managed Agents in anthropics/claude-quickstarts. Its host side is the same poller the Docker demos use, with `on-work.py` in place of `on-work.sh`. Each session runs in an Archil persistent sandbox with a shared EDGAR disk instead of a local container. The demo needs extra Archil credentials, described in its README, along with these commands, the second of which is a one-time data load:

```
pip install -r requirements.txt
python seed.py
```

Session creation is wrapped in `./fanout.sh`.